Both `anthropic` (the default, which calls the Claude API) and `bedrock` (Amazon Bedrock) let a self-hosted Claude Managed Agents server find a model in the provider's model list. For that reason, these two `inference.provider` values usually need no settings change for a model newer than the server's release. The remaining three values work differently: under `vertex`, `foundry` or `gateway`, you add the newer model to the server's settings yourself.